**Q: Our shared repo's CLAUDE.md keeps getting longer because every team adds to it. Is that actually a problem for Claude Code, and what should we do about it?**

A: Anthropic warns about this pattern in its June 2026 article on steering Claude Code. A shared CLAUDE.md grows like any unowned config file: "every team appends its own instructions and nothing gets deleted." Every line then loads into every session for every engineer in the repo, relevant or not. That consumes tokens and dilutes adherence to the instructions that matter.

As the file grows, Anthropic advises moving team-specific conventions into path-scoped rules, which load when matching files are touched, and moving procedures into skills, whose full body loads when invoked. Both load only when relevant.